An engineer at a small game studio wants to draw a participant's camera picture inside his own renderer. His shader takes each image plane as its own input, and some of his scenes need transparency.

In the Zoom Video SDK for Windows, a raw video frame is a `YUVRawDataI420` object, documented in the API reference of the partner-built Zoom plugin. It offers the pixels two ways:

```cpp
virtual char* GetYBuffer() = 0;
virtual char* GetUBuffer() = 0;
virtual char* GetVBuffer() = 0;
virtual char* GetAlphaBuffer() = 0;      // Optional alpha channel
virtual char* GetBuffer() = 0;           // Full YUV buffer
virtual unsigned int GetBufferLen() = 0;
```

For his shader he reads the Y, U and V planes separately with the first three methods. `GetAlphaBuffer()` provides the alpha channel, which is optional. A tool that wants the whole frame at once can use `GetBuffer()` together with `GetBufferLen()`.